**What to do first, and what to save for last, when adopting Claude Fable 5.2**

New prompt text comes last when an agent moves to Claude Fable 5.2, after three other jobs are finished. The developer first compares effort levels against their own evals. An audit of inherited system prompts, skills, notes and harness text follows. Next, the longest agentic tasks are run so that unwanted behaviors can be seen. Only then are fixes added, each separately and each measured for effect and token cost. This sequence of sweep, review, observe and fix is the recommended migration order for Claude Fable 5.2.